**Four false beliefs about broken thinking history on Claude**

Preserved thinking binds each `thinking` block to the conversation before it, on models including Claude Fable 5.1 and Sonnet 5.5. Editing an earlier turn makes the later blocks fail a prefix check. These beliefs about the Messages API's reports of that failure are wrong.

**"My responses mention no drops, so there were none."** Look at the request headers first. The `input_transformations` field exists only when the request carried `anthropic-beta: thinking-binding-controls-2026-08-01`; without it, blocks can be dropped with no report. With it, a thinking-capable model returns the field beside `usage` on every response.

**"A request that got no error passed the check."** On Claude Fable 5.1, for example, a request with the beta header and `prefix_mismatch_behavior` unset can succeed and still list `thinking_mismatch_allowed` entries. Every thinking block after the edit receives one, and the reason is always `prefix_binding_mismatch`. A request that sets the field, to `"error"` or `"drop_block"`, never receives this type.

**"The diagnosis header was missing, so the history is intact."** The `anthropic-thinking-prefix-mismatch` header is unpublished and optional. Its absence tells you that no diagnosis arrived, and nothing about whether the conversation broke. The same holds when the replay script `drop_block_probe.py`, run with `--stream`, prints no "why:" line, because streamed responses can miss the header.

**"The 400 will clear if I back off and resend."** With `prefix_mismatch_behavior` set to `"error"`, the API refuses the request before producing output, and the cause is in the request body. The same body earns the same 400 each time.